**Testing a command-holding mod without installing it**

To see a risky command such as `rm -rf build` paused in Claude Code for just one session, load a plugin folder directly with `--plugin-dir`. The folder to load is `blast-radius`, home of the Blast Radius mod. It sits under `claude-code-playground/claude-code/mods`, reached by cloning `https://github.com/anthropics/claude-code-playground.git`. From that parent folder, check the plugin first and then launch it:

```bash
claude plugin validate ./blast-radius
claude --plugin-dir ./blast-radius
```